`sshClientPath`, when it names a per-user OpenSSH client under `%LOCALAPPDATA%\` for Claude Desktop on Windows, needs an app restart after it is changed or removed. Have users quit and reopen Claude Desktop, because a running app can keep using the old client. If the client's folder name contains a version number, change the path in machine policy and in the bootstrap server's response together at each upgrade.